Assuming that a thread on the Claude API will still be usable at any later date is a mistake. Its lifetime follows rules, and specific things can bring it to an end. The feature that defines this behavior is Message Threads, one of the advanced features of the Claude API, which is used through the `thread` field and includes replay among its mechanics.